**Q: I look after our Macs. Where does the setting that limits Claude Desktop to our organization go? And what is it called if I work from the configuration template?**

The setting is the `forceLoginOrgUUID` key, with your Claude organization's ID as its value. On macOS, if the Mac has a machine profile for Claude Desktop, add the key to that profile. In the Claude Desktop configuration template, you set the key through the **Required organization** setting. Either way, update to Claude Desktop 2.37337.0 or later first, since earlier versions ignore the Enterprise Admin Console when the key is set, and restart the app once the profile reaches the device.